Kenji is wiring a sales database, an email campaign tool and a team chat app together, and he wants one entry point that sends each request to the right helper. Anthropic's article "Building multi-agent systems: When and how to use them" (January 23, 2026) sketches this in Python. A `CRMAgent` and a `MarketingAgent` each have their own system prompt and 8-10 domain-specific tools, and an `OrchestratorAgent` routes requests:

```python
class OrchestratorAgent:
    """Routes requests to specialized agents"""
    def execute(self, user_request: str):
        response = client.messages.create(
            model="claude-sonnet-5-5",
            max_tokens=1024,
            system="""You coordinate platform integrations. Route requests to the appropriate specialist:
- CRM: Contact records, opportunities, accounts, sales pipeline
- Marketing: Campaigns, lead nurturing, email sequences, scoring
- Messaging: Notifications, alerts, team communication""",
            messages=[
                {"role": "user", "content": user_request}
            ],
            tools=[delegate_to_crm, delegate_to_marketing, delegate_to_messaging]
        )
        return response
```

The orchestrator runs on `claude-sonnet-5-5`. Its system prompt lists what each domain covers, and its three tools hand the work to the specialists.